**Q: We want our MCP server to run without sessions. Do the official SDKs support that, or do we have to build it ourselves?**

You most likely have it already. When SEP-2567 (Sessionless MCP via Explicit State Handles, created 2026-03-11, status Final) was written, every official Model Context Protocol SDK except the PHP SDK provided a stateless mode. The mechanism is simple: the server does not generate a session ID. The TypeScript SDK exposes it as `sessionIdGenerator: undefined` and the Python SDK as `stateless_http=True`. PHP was the one exception at that time. The SEP is preserved as a historical record and does not reflect later protocol changes, so the current MCP specification and its changelog are authoritative for requirements.